# Worked Example: Debugging a Zoom Virtual Agent Web Integration

A developer has added the Zoom SDK to a site and runs into several problems in turn. Each step below applies the advice of the web troubleshooting guide in the virtual-agent skill of the Zoom plugin, a partner-built Claude plugin in Anthropic's knowledge-work-plugins repository.

**Step 1: `window.zoomCampaignSdk` is undefined.** Following the guide, the developer verifies that the script URL can be reached and that nothing is blocking it. The developer also checks the order of operations, confirming that initialization finished before any method was called.

**Step 2: the site's CSP blocks the SDK.** CSP, or Content Security Policy, governs which resources the page may load. The developer adds CSP directives covering the script, connect, media, font and image paths that the Zoom SDK requires. A re-test follows with the browser console open, watching for wasm (WebAssembly) or websocket policy errors.

**Step 3: the campaign does not trigger.** For this symptom the guide directs attention to the campaign's targeting rules and page conditions, so the developer validates both. The developer then inspects the network calls and reads the config and style responses.

**Step 4: external links misbehave.** In this integration, startup triggers external links, which is the situation in which the guide advises avoiding fragile `defer` script behavior. The developer stops relying on that behavior and, as the guide prefers, writes explicit handling for the `target="_blank"` and `window.open` flows.